Hana runs the tooling for a small architecture practice, and she is building an admin screen. When a colleague clicks on one of the containers holding an agent's memories, the screen should offer three buttons: view, edit and remove.

With Claude Managed Agents for Amazon Bedrock, the beta Memory Stores API calls each such container a memory store, and one path handles all three buttons. The store's ID goes in the path, and the method selects the operation:

```
GET    /anthropic/v1/memory_stores/{memory_store_id}
POST   /anthropic/v1/memory_stores/{memory_store_id}
DELETE /anthropic/v1/memory_stores/{memory_store_id}
```

GET retrieves the memory store, POST updates it, and DELETE deletes it. Hana wires the edit button to POST, because that is the method this API uses for updates. Her screen builds the URL once per store and reuses it for each button.